**I was assuming Mantic's dashboard tools for Claude are limited to listing dashboards, with nothing for adding or removing questions. Have I got that wrong?**

You have. Besides `list_dashboards`, Mantic's listing in the Claude marketplace names `add_question_to_dashboard` and `remove_question_from_dashboard`. Search is covered by two further tools, `search_dashboard_questions` and one called simply `search`. That makes five dashboard and search tools in all: `list_dashboards`, `add_question_to_dashboard`, `remove_question_from_dashboard`, `search_dashboard_questions` and `search`. Mantic is a forecasting listing that can be added to Claude, and its description says it helps users find forecasting questions and explore curated dashboards, along with inspecting probabilistic forecasts and their reasoning.